Beatriz plans weddings and corrects supplier prices almost daily. A freelancer once sent her a cost sheet whose grand total never moved, because it was a pasted number. She wants to know whether an agent's workbook would behave the same way.

The `xlsx` skill in the Excel demo of Anthropic's claude-agent-sdk-demos repository marks this issue as critical. Its instruction to Claude reads: "Always use Excel formulas instead of calculating values in Python and hardcoding them." Hardcoding means writing a finished number into a cell. The stated reason is that formulas keep the spreadsheet dynamic and updateable, able to recalculate when the underlying data changes. The rule applies to all calculations, including totals, percentages, ratios and differences. For Beatriz, that covers the grand total, each supplier's share of the budget, and the gap between quote and invoice.